A helper script at a 3D-printing troubleshooting app names each uploaded answer after the team's internal ticket, such as `ticket-482.json`. Days later, none of Anthropic's investigation requests have resolved.

The naming is the fault. Each request is a Safety Case in Enterprise Frontier Safeguards, a Claude Platform beta, and its response file must be named after the Safety Case's `id`, which starts with `rvc_`. The path is `review-responses/<case_id>.json`, or `<organization ID>/review-responses/<case_id>.json` in Google Cloud Storage, and the `case_id` field must hold the same ID. This belongs at `review-responses/rvc_01Hq3Zt8KpWv5NcR2yLbXs7D.json`:

```json
{
  "schema_version": 1,
  "case_id": "rvc_01Hq3Zt8KpWv5NcR2yLbXs7D",
  "submitted_at": "2026-11-25T16:02:10Z",
  "determination": "no_violation"
}
```

When `status.type` stays `open` past a day, the team should also verify that the file is plain JSON, at most 256 kB, without a byte order mark. Further rules cover fields, categories and encryption.